Claude Meetings cost does not all sit in one row when the Claude API's beta cost report at `/v1/organizations/analytics/cost` is grouped by product. Usage such as Claude drawing on a member's connectors during a meeting is recorded as the member's own. Some organization-level Meetings work shows up as `claude_code`, including work done before the organization's reports started showing a separate Meetings label. That label, for work Claude Meetings runs on behalf of the organization instead of a user account, is `claude_meetings`.